The Anthropic account team's confirmation is what clears you to remove Anthropic's grants from a customer-owned Google Cloud bucket in Enterprise Frontier Safeguards (EFS, in beta). Talk to the team and wait until they say that Anthropic has stopped using the bucket. The end of writes isn't enough, because Anthropic keeps needing access to read what's stored and to delete what has expired. Before that conversation, stop any pipeline from applying the setup file, since a `terraform apply` creates Anthropic's grants again.